Anthropic's Enterprise AI Transformation Guide for Life Sciences gives four examples of frameworks that demand rigorous compliance from life sciences organizations adopting AI: GxP, 21 CFR Part 11, FDA guidance, and the EU AI Act. The guide counts these compliance demands among the reasons that companies feel less ready for AI than their plans suggest.